The Team Chat webhook guide in the Zoom plugin (anthropics/knowledge-work-plugins) lists four success indicators for a chatbot webhook, meaning the HTTP POST requests Zoom sends to a bot's endpoint URL when events occur:

1. Zoom successfully validates the endpoint URL.
2. The `bot_installed` event fires when the bot is added.
3. The `bot_notification` event fires when a slash command is used.
4. Button clicks trigger `interactive_message_actions`.

The first indicator concerns setup, and the other three are named events produced by actions taken in Zoom.